**Our frontend and backend conventions have almost nothing in common. Can Claude Code use different skills depending on which package it's working in?**

Yes. Each subdirectory can hold its own skills in its own `.claude/skills/` folder. The backend might keep `packages/api/.claude/skills/api-testing/`, which teaches the API package's testing patterns. The frontend might keep `packages/web/.claude/skills/component-patterns/`, which describes its component conventions.

When Claude works on a file in `packages/api/`, it can load the api-testing skill. When it works on a file in `packages/web/`, it can load the component-patterns skill. Skills load on demand, when Claude determines one is relevant, and Claude judges this from each skill's name and description. Write short descriptions that lead with words a request would contain.